**Translating a Python token-count script to the `ant` CLI. What replaces `open("CLAUDE.md").read()`?**

An `@` followed by the file path. Inside the `--message` argument of `ant messages count-tokens`, set the content to `"@./CLAUDE.md"`, and the command counts the tokens of that file:

```sh
ant messages count-tokens --model claude-opus-5-6 \
  --message '{role: user, content: "@./CLAUDE.md"}' \
  --transform input_tokens -r
```

The Anthropic Python SDK version does the same job by reading the file itself and passing the text along as `messages=[{"role": "user", "content": open("CLAUDE.md").read()}]`. Both forms count a `user` message made of the file's contents, and both report the result as `input_tokens`. Carry over the model ID from your script too, since Claude token counts are model-specific and should match the model used for inference.